**Where `/pr-comments` went in Claude Code**

*Question:* I've always used `/pr-comments` to read review feedback on my GitHub pull requests. It's not working on my updated install. What's the new syntax?

*Answer:* There is no new syntax, because `/pr-comments [PR]` was removed in Claude Code v2.1.91. Ask Claude directly instead, with a message like "Show me the comments on this pull request."

What you remember applies to versions before v2.1.91. On those, the command fetched and displayed the comments from a GitHub pull request. It detected the PR for your current branch automatically, or you could pass a PR URL or number. It also required the `gh` CLI.